One helper function builds every Claude call for an online pharmacy's FAQ system: live chat, a nightly bulk rewrite, and a cost estimator. Adding `fallbacks` to that helper broke things in three places.

Server-side fallback, the Claude API beta that retries refused requests on another model, doesn't combine with these features:

- **Client-side fallback.** The live chat's client already retried refusals through middleware, and the SDK raises an error when both are used. Requests with `fallbacks` need a client with no middleware.
- **Batch processing.** It doesn't accept `fallbacks`, so the nightly job omits the field.
- **Token counting.** It doesn't accept the field either. The estimator counts tokens with each model's ID, making one count for the requested model and one for each backup.